**Claude gave me a tidy summary of my target journal's AI policy, quotes and all. I can save that and rely on it for this paper and the next few, right?**

Not without checking, and not for later papers. Claude Academy's AI Fluency for Scientists course (beta) has you open the journal's policy and find each quote yourself. Claude's answers tell you where to look, while the policy itself is the authority. A saved summary can also go out of date, because these rules change often. Read the policy again each time you submit, including when you return to a journal whose rules you have already checked.